**Q: Claude + files in my Drive. Possible?**

Yes, through the Google Drive connector. A connector links Claude to an outside service, and the Google Drive one lets Claude search your Drive files and read them. Pick it when you want Claude to track down a file in your Drive or read what a file says. It is separate from two other Google connectors for the Claude apps: Gmail, which is for searching and analyzing your emails, and Google Calendar, which is for meetings, attendees, availability, and event changes. Having Google Calendar connected isn't the route to your files; Google Drive is.